**Diagnosing failures in a Managed Agents session on Amazon Bedrock**

Problems during execution fall into 14 error variants. Model trouble is split three ways: overload (reported only once automatic retries have run out), rate limiting, and request failures from any other cause. MCP (Model Context Protocol) servers have distinct variants for failed connections and failed authentication, and hitting a tool use limit has its own as well. In the beta List Events response, the variant sits in the `error` field of a `session.error` event:

```
GET /anthropic/v1/sessions/{session_id}/events?types[]=session.error
```